**Is it true that reselling Claude now means signing ZDR paperwork regardless of what we offer?**

Someone at a meetup said so and I've been holding our launch.

**Answer:** That overstates it. You can offer any Claude model with standard data retention without the ZDR terms.

The terms matter in a narrower case. On certain models, your platform needs them in place before it offers end customers zero data retention (ZDR) in promptable offerings. User profiles, which let Anthropic tell each end customer's requests apart, are also required for end customers who get ZDR from you on certain models.

If ZDR is in your plans, ask your Anthropic account team two things: whether this covers the models you offer, and by what date you need user profiles set up.